A university's IT portal lets staff edit Claude's settings for a Slack channel and then shows the effective result. To save a round trip, the developer asks for resolved values in the save request itself, and every save now fails with `400`.

In the Claude Tag API, a beta limited to Claude Enterprise organizations, the `include_inherited` query parameter belongs on `GET` requests that return channels or workspaces. Sending it with a setup or an update produces `400`, as does giving it a value that isn't a boolean.

A setup or update response always carries stored values, meaning what the channel or workspace itself holds, never values resolved through inheritance. The portal therefore needs two calls. It first sends Update Slack Channel without the parameter. It then reads the channel with `include_inherited` set to `true` and displays those settings.